**Resuming a pipeline run without uploading again**

Suppose Monday's plugin build is held up by its content scan, and Tuesday's run should only look at the result. That run needs no upload: it begins at **Check the new version's scan** in the Plugins API release pipeline, using the version ID saved on Monday. If changed files are ready on Wednesday, they are uploaded as the next build, which the blocked build does not prevent. Checks on Monday's build end after Wednesday's, or any later one, is promoted.